**Mailtrap MCP server: sandbox message tools**

The Mailtrap MCP (Model Context Protocol) server, listed as a plugin in the Claude marketplace, has three tools for sandbox email messages. The sandbox is Mailtrap's environment for testing emails. The tools are named as follows:

```
send-sandbox-email
get-sandbox-messages
show-sandbox-email-message
```

All three carry the word "sandbox" in their names.